**Q: If I follow the claude-for-legal study plan exactly and use cram mode's high-yield list, I'll be covering what's on the bar and should pass, correct?**

No. The study-plan skill in the claude-for-legal law-student plugin disclaims both points. On passing, it offers no guarantee: "The plan is a scaffold. The work is on you." On content, it says it does not predict the exam. Cram mode, the skill's short-timeline setting that favors high-yield topics over full coverage, ranks subjects by how often they have appeared historically, and a high-yield subject is not guaranteed to be tested. The skill also tells Claude to tag any claim that something is definitely on the exam with `[UNCERTAIN — past frequency is not a prediction]`.